Omar's log viewer looks foreign inside Claude. Its labels use a typeface he picked himself, and he also needs a fixed-width font so that the log lines align.

The viewer is an MCP App, an interactive interface that appears within a Claude conversation. MCP Apps automatically receive style variables from the host client as CSS custom properties, and two of them are font family tokens. `font-sans` has the value `"Anthropic Sans, sans-serif"`, and `font-mono` has the value `"ui-monospace, monospace"`.

```css
.label {
  font-family: var(--font-sans);
}

.log-line {
  font-family: var(--font-mono);
}
```

Omar applies `font-sans` to headings and labels and `font-mono` to the log output. When the app runs inside Claude, the host client provides Anthropic Sans at runtime through the style variables. For local development, he can download and install the fonts from https://brand.anthropic.com/typography.